The Document Skills plugin in the Claude marketplace on claude.com names its skills under the heading "What's included". The list includes academy-guide, algorithmic-art, brand-guidelines, canvas-design, claude-api and discernment-nudge. Each name appears with a description that says what the skill does or when it should be used, such as a request for a poster in the case of canvas-design.